**Objecting to a tool result versus replacing it in Claude Code**

A hook that runs after a tool call in Claude Code may want to tell Claude that something is wrong with the result, or it may want Claude to read different output altogether. These are separate `PostToolUse` fields. For the objection, write the explanation in `reason` and set `decision` to `"block"`; Claude then sees the explanation beside the unchanged original output. For the substitution, return `updatedToolOutput`.